**Questions and answers on the Smartling plugin for Claude**

*What is Smartling?*
It is a cloud-based platform for translation management. According to its entry in the Claude plugin marketplace, it is "used by global brands to translate and manage localized content at scale." The plugin is an MCP server, which brings Smartling's tools into an AI assistant.

*Does a quick translation respect a team's terminology?*
The listing says that text is translated instantly with Smartling's MT API, and that the user's glossary, style guide and preferred terminology are applied.

*Can quality problems be handled from the assistant?*
Yes. String issues and quality questions between reviewers and linguists can be raised, tracked and resolved. Strings themselves can be searched, tagged and reviewed across projects.

*What reporting and organizational information is available?*
Vendor and translator assignments, word count reports and workflow details can all be reviewed. The server also lists projects, users and accounts across a Smartling organization.

*How many tools does the server list, and what are they called?*
There are seven. Three have names that refer to finding or defining tools: `smartling_list_tools`, `smartling_search_tools` and `smartling_get_tools_definition`. Two names concern skills: `smartling_list_skills` and `smartling_load_skill`. The last two refer to execution: `smartling_execute_read_only_tool` and `smartling_execute_write_tool`.